**The shared memory limit of a thread's scripts**

One memory limit covers all the open scripts of a thread in Claude Managed Agents with async tools (beta). Each script, its data, and its open calls count toward it. The limit can be lower while other threads or sessions use a lot of memory. Past it, the server ends one or more of the scripts and closes their open calls, and the agent gets an error. A script that ends might not be the one that passed the limit.